A claim that a vendor caused a defect needs a person's confirmation before anyone acts on it, so the claude-for-manufacturing plugin puts that confirmation in the payload. When `root-cause-capa` passes a supplier-caused flag to `supplier-quote-request`, three fields record it under rule 8. Who confirmed the determination goes in `approved_by` (string or null), and when goes in `approved_at` (timestamp with zone, or null). Neither can be missing if the flag is to be acted on. The flag's status is always required and is held in `approval_state`, which takes `draft`, `approved` or `rejected`.